Supported models for Claude Managed Agents outcomes (beta), which have an agent iterate toward a rubric-graded result, span five families:

- Fable: `claude-fable-5-2`, `claude-fable-5-1`, `claude-fable-5`
- Mythos: `claude-mythos-5-2`, `claude-mythos-5-1`, `claude-mythos-5`, `claude-mythos-preview`
- Opus: `claude-opus-5-6`, `claude-opus-5-5`, `claude-opus-5`, `claude-opus-4-8`, `claude-opus-4-7`, `claude-opus-4-6`, `claude-opus-4-5-20251101`
- Sonnet: `claude-sonnet-5-6`, `claude-sonnet-5-5`, `claude-sonnet-5`, `claude-sonnet-4-6`
- Haiku: `claude-haiku-5-5`, `claude-haiku-4-5-20251001`

The list contains twenty model IDs in total, and two of them, `claude-opus-4-5-20251101` and `claude-haiku-4-5-20251001`, include a date suffix.